Switching a desktop agent from Claude Haiku 4.5 to Claude Sonnet 4.6 also means changing its beta header. Both models have the computer use tool (screenshot, mouse and keyboard control) in beta, but each needs a different value on every request. Haiku 4.5 takes `computer-use-2025-01-24`. Sonnet 4.6 takes `computer-use-2025-11-24`, the same header as Claude Opus 4.5, Opus 4.6 and Opus 4.7. The tool version changes too, from `computer_20250124` to `computer_20251124`. Claude Opus 4.5 is deprecated on Anthropic-operated platforms. After the switch, a TypeScript SDK call in the beta namespace passes:

```typescript
betas: ["computer-use-2025-11-24"]
```